**Percent change or raw numbers on the first line?** Comparing a rewritten prompt to the baseline in our Claude app's eval.

Raw numbers. For side-channel metrics (latency, cost, output tokens), open with the absolute values and follow with the relative change:

```
19.8 s/turn, $0.031/call, 480 output tokens
33% faster than baseline
```

The absolute value is what people will feel in production. A line reading only "33% faster than baseline" leaves the reader unable to tell whether a turn takes 2 s or 20 s. The percentage is still worth reporting, as long as it comes second.